**One script passes the memory limit and a different one is ended**

Two scripts are open in a thread, the first takes the total memory too high, and the server ends the second. That outcome is allowed, because usage is measured across the thread's open scripts together, including their data and open calls. More than one script can be ended. Their open calls get closed, and an error goes to the agent. Heavy memory use in other threads or sessions can bring the threshold down. The rule is the memory limit of async tools in Claude Managed Agents (beta).